**Passing several plugins to `--channels`**

The `--channels` flag in Claude Code chooses which channels are enabled for a session. A channel is an MCP server, installed as a plugin, that pushes events into the running session, and the feature is in research preview. The flag is not limited to one plugin: list several, separated by spaces. This example enables both the fakechat and iMessage plugins:

```bash
claude --channels plugin:fakechat@claude-plugins-official plugin:imessage@claude-plugins-official
```